**Q: statusDetails options for resolving or ignoring a Sentry issue?**

The `statusDetails` field is an object in the body of Sentry's issue update, `PUT /api/0/organizations/{org}/issues/{issue_id}/`. The `sentry-api` skill reference in Anthropic's claude-tag-plugins repository lists three options for resolving an issue, tied to a named release, the next release or a commit:

```
{"inRelease":"ver"}
{"inNextRelease":true}
{"inCommit":{"repository":"o/r","commit":"sha"}}
```

It lists five options for ignoring an issue:

```
{"ignoreDuration":<min>}
{"ignoreCount":N}
{"ignoreWindow":<min>}
{"ignoreUserCount":N}
{"ignoreUserWindow":<min>}
```

Of the five, `ignoreDuration`, `ignoreWindow` and `ignoreUserWindow` are given in minutes, while `ignoreCount` and `ignoreUserCount` take a number N.